Rules questions about board games are answered by a publisher's Claude API bot. Its developer plans to lock away a fifth of the eval questions so that the winning fast setup can be confirmed on material it was not selected on.

A measured latency search, where many latency changes are weighed on an eval, ends with a final re-run whose numbers are the ones reported. Tasks are set aside for it on one condition: both the set-aside group and the remaining group must keep enough tasks for the chosen percentile. The developer checks each group against the percentile in rule 1. If both are large enough, the split goes ahead. If either falls short, nothing is set aside, the final re-run is a fresh pass over the same tasks, and the report says so. This is settled alongside the decision rules, before the first comparison.